**Exemptions from the MCP conformance test requirement**

The conformance test requirement, which keeps some Model Context Protocol (MCP) Specification Enhancement Proposals (SEPs) from `final` until a conformance scenario and traceability file exist and the scenario passes, has three exempt groups. Process SEPs are exempt, and so are Informational SEPs. The third group is Standards Track SEPs with no observable protocol behavior, such as documentation clarifications, schema annotations that do not change validation, and implementation-hardening recommendations. A Standards Track SEP that introduces or modifies observable protocol behavior is not exempt.